**My code rebuilds the `tools` array from a config file on every turn. If someone edits that config while conversations are running, what breaks?**

Two things break on the Claude API. The prompt cache restarts, because `tools` sits at the very front of the prompt prefix. Earlier thinking blocks also become invalid, and the request that sends them back can fail with a 400. That 400 is returned on every account for Claude Opus 5.6, Claude Sonnet 5.6, Claude Fable 5.2 and Claude Mythos 5.2, and possibly on other models that run the check. Snapshot the tool definitions when a conversation starts and reuse them unchanged. For a change that can't wait, use a `tool_addition` with a `tool_definition` under beta `inline-tools-2026-09-15` where your platform offers it; otherwise apply the new config to new conversations only.